Whichever Claude model an application calls, schema-validated tool arguments are within reach, because all models support them in the Messages API. Requests go to the `/v1/messages` endpoint, which the Python SDK reaches through `client.messages.create`. The capability is named strict tool use, and a tool in the request's `tools` list opts in by setting `strict: true` next to its `input_schema`.